Can an application hand every batch of Claude's tool calls to `asyncio.gather` or `Promise.all`? Usually the choice is open, since the Claude API prescribes no execution order for multiple calls in one response. For two tools, though, concurrency is not an option. Their batches have to be executed one call after another, halted as soon as a call fails, and completed with `is_error: true` results for whatever did not run. Those two are the computer use tool and the browser use tool.